A backend developer at a logistics company has an old Python script that takes the first item of Claude's reply and treats it as the summary. On some runs, the first item is no longer the summary.

A Claude API response holds its output in `response.content`, a list of blocks that each have a type. The Claude Cookbook guide "Summarization with Claude" warns that current Claude models may return a leading thinking block, so code should not read the answer from `response.content[0]`. The guide's `get_text(response)` helper keeps only the blocks whose type is `"text"` and joins them:

```python
text_blocks = [block.text for block in response.content if block.type == "text"]
summary = "".join(text_blocks)
```

This finds the answer whether or not a thinking block comes first. She should also handle an empty `text_blocks` list, as the helper does by raising a `ValueError`, because a response can contain no text block at all.